Can a service use its existing SPIFFE identity to call the Claude API? It can, as long as its issuer, whether SPIRE or a different SPIFFE-conformant implementation, emits OIDC-compatible JWT-SVIDs, the signed JSON Web Token form of a SPIFFE identity. An X.509-SVID will not work for this purpose, so a service holding only that credential needs a JWT-SVID made available first. The Anthropic feature that accepts the JWT-SVID is Workload Identity Federation (WIF).